**Claude is unreachable on switch-over day**

On the day her employer moves from Claude Team to a sales-assisted Enterprise plan (one arranged through the Anthropic sales team), a market analyst named Aisha finds that she can't get into Claude. She messages the help desk to ask whether her account is broken.

A brief disruption at cutover is expected. Users can't access Claude while provisioning of the Enterprise organization is in progress.

After the migration is complete, Aisha should log out and log back in. Doing so refreshes her session and clears any cached legacy settings. The same step applies to all users, admins as well as standard users, so the help desk can send one instruction to the whole organization once the migration has finished.